**Assessments used by Cloverleaf in Claude**

Cloverleaf, an integration in the Claude marketplace, works from personality and strengths assessments that a team has already taken. The assessments it names include DISC, 16 Types, Enneagram and Motivating Values. Cloverleaf turns the results into coaching that a user can apply in the moment, delivered directly inside Claude. A Cloverleaf account with completed assessments is required for this.